**Matching the header that your gateway expects from Claude Desktop on 3P**

Unless told otherwise, Claude Desktop on third-party (3P) presents the gateway credential as `Authorization: Bearer`. A self-hosted LLM gateway that reads an `x-api-key` header instead needs the scheme changed from `bearer` to `x-api-key`. That choice lives in `inferenceGatewayAuthScheme`, which Claude Desktop has read since 1.3036.0. The gateway's API key itself is a separate string, stored in `inferenceGatewayApiKey` (since 1.2581.0).